Rechecks of `scan_unavailable`, the Claude Plugins API reason for a content scan that could not run or whose result is unavailable, should end at a time limit that you choose, such as 1 hour. What follows depends on the plugin's history. If none of its versions has ever had a `pass` or `warn` scan, get a new scan at that point. If one has, try again later. Requests that send the `ce-plugins-2026-09-01` beta see the reason written with hyphens.